**Q: I keep postponing prompt caching because choosing breakpoints sounds like a project. Do I have to work them out myself?**

No, the Claude API offers two low-effort routes. Automatic caching places the breakpoints (the markers that end cached content) for you. Alternatively, the Claude API skill that ships with Claude Code can add caching to an existing integration from one prompt:

```text
/claude-api add prompt caching to this integration
```

When Anthropic ran the skill on the code behind its cost measurements, it set three breakpoints: one on the system block, and one on each of the two most recent user turns.